**Connecting AWS, Google Cloud, or Azure for a CVP application**

To connect a cloud account, an applicant clicks "Link account," picks a provider, types in the account details, and finishes the setup step specific to that provider. Confirmation takes two clicks in order: "I've granted access" followed by "Verify." The applicant then goes to the Programs page, selects "Cyber Verification Program," and clicks "Apply." The linking part of this Cyber Verification Program (CVP) process begins on the Linked accounts page of Anthropic's Verification Portal, at portal.anthropic.com/linked-accounts.